**Sticky routing and data retention**

Sticky routing, which lets server-side fallback (beta) send later Claude API requests directly to a conversation's fallback model, depends on a small stored record. The record has two parts: a hash of the conversation's start and the ID of the model. Conversation content is never part of it. Under zero data retention (ZDR), or with customer-managed encryption keys, no record is written, and those requests consequently have no sticky routing.